Substitution variables in the `server` block of an MCPB v0.4 manifest (MCPB packages a local stdio MCP server with its runtime) work only in `mcp_config.args` and `mcp_config.env`. There are three. `${__dirname}` is the absolute path to the unpacked bundle directory, `${user_config.<key>}` is the value that the user entered at install time, and `${HOME}` is the user's home directory.

```json
"mcp_config": {
  "command": "node",
  "args": ["${__dirname}/server/index.js"],
  "env": {
    "API_KEY": "${user_config.apiKey}"
  }
}
```